On Monday morning, the translation tool at a subtitling studio stops working for everyone in the building. Over the weekend the internet provider gave the studio a new IP address, and requests to Claude from there are now refused.

The cause is the organization's IP allowlist. While it is on, requests from the new address are blocked until someone adds it. The Claude Admin API (IP allowlist feature in beta) lets the studio's own network systems make that addition: read the list with `GET /v1/organizations/ip_allowlist`, then `POST` the full list, including the new range, with the version from the read. While the allowlist is on, those calls must come from an address already on the list, so they can't come from the new address.

The same endpoint can remove ranges that the studio no longer uses, and a read alone serves for an audit.